**Why a resumed turn shows the same context edits**

Resuming a paused Claude turn and seeing the earlier edits applied again, with none added, is expected. Until a server tool result arrives, the resuming request makes no fresh edits. The behavior belongs to requests that carry a resumption token of type `available`, and it defines how context editing works alongside the Resumable Messages beta (`resumption-2026-10-08`).